**What `"behavesAs": "claude-sonnet-5"` does for an alias**

In Claude Desktop on third-party (3P), version 4.29.0 or later, this entry maps a model ID to Claude Sonnet 5 with `behavesAs`:

```json
{
  "inferenceModels": [
    {
      "name": "acme-claude-sonnet",
      "behavesAs": "claude-sonnet-5"
    }
  ]
}
```

The picker then lists `acme-claude-sonnet` with the effort levels of Claude Sonnet 5 in the Claude and Code tabs, plus its **Thinking** switch in the Claude tab. The starting effort is Claude Sonnet 5's recommended level. `defaultModelEffort` (the default model's starting level) and `maxEffort` (the per-model cap) continue to apply.